Because spending climbs roughly linearly with session count and session length, a large first run costs more before anything is known about how well Claude curates the memory store. A trial on a few sessions reveals the curation quality at lower cost, and the output store can be discarded since the input store is never modified. Larger batches follow once the results are satisfying. That is the recommended path for dreams, the research preview memory-reorganizing jobs of Claude Managed Agents.